**Users report "path does not stay inside the marketplace directory" and "Plugin source path refused." Same bug?**

They share a cause when users added your Claude Code plugin marketplace by a URL to its `marketplace.json` and your entries use relative paths like `./plugins/my-plugin` as their `source`. The stage decides the wording:

- A new install fails with `its marketplace entry path does not stay inside the marketplace directory`.
- A plugin that's already installed fails to load with `Plugin source path refused`.

With a URL-based marketplace, Claude Code downloads the JSON file alone, so the relative directory was never fetched. Switch each entry to an independently fetchable source such as a GitHub repository, or move the marketplace into a git repository that users add by its repository URL.